If you want a single HTTP client to work across all `/v1/compliance/*` endpoints of the Claude Compliance API, do not rely on a default API version. A request that names no version is handled in two ways: some endpoints answer with a 400 `invalid_request_error`, while the rest process it as `2023-06-01`. Sending an available version on each call removes that split. The version goes in the `anthropic-version` header, for example `anthropic-version: 2026-10-21`.